**Has the MCP Agents Interest Group already settled where the agent loop is supposed to run?**

No. The charter of the Agents Interest Group in the Model Context Protocol (MCP) community doesn't predetermine where inference or agent loops run. It leaves a second question open too: whether a particular capability belongs in Tasks, in an Agents Extension, or in existing MCP primitives. The group evaluates both questions through its discussions. Its weekly Working Session covers technical discussion, research, and proposal review, and the group builds narrowly scoped proofs of concept where they help choose among Tasks, an Agents Extension, and existing primitives.